A courier cooperative is folding its standalone route-summary skill into a larger dispatcher plugin. The upload is refused, and the team argues over which copy has to give way.

Either one can. The Plugins API, available to Claude Enterprise organizations, returns `409` with `error_code` `skill_name_taken` when a plugin in the library marketplace contains a skill that has the name of an organization skill. The error's `details.skill_name` says which name collides.

The first option changes the plugin: retry with an upload or a version that has no skill of that name, which leaves the organization skill in place. The second option changes the organization: remove the organization skill in claude.ai and try again. Since the cooperative wants the plugin's copy to take over, the second option matches its plan.